**Q: Experienced Workspace admin here. For Claude Tag's access to Drive and Calendar, can I just hand over a GCP service-account key with domain-wide delegation?**

The recommended pattern for connecting Google Workspace (Drive, Calendar, Docs) to Claude Tag is a virtual user. Create an account like `claude@yourcompany.example.com` and share with it the folders and calendars that Claude needs.

If you do use a GCP service-account key with domain-wide delegation (DWD), lock it down in two ways. Restrict the delegation to that single subject, the virtual user, and grant the minimum OAuth scopes. Left unrestricted, DWD can impersonate any user in your domain. Keep in mind that anyone in a Slack channel where the connector applies can use the credential through Claude.